A unit test in a birdwatching app asserts that the output tokens reported for a reply never exceed the cap set on the request. It passed until the team added server tools to the Claude Opus 5 requests. Now a call with `max_tokens` of 2,000 sometimes reports a larger number.

The test's assumption is wrong, and the Claude API is behaving as designed. A request with server tools can call the model more than once, so its `usage.output_tokens` can be higher than `max_tokens`. The team should drop the assertion for requests that include server tools, and any token tracking should read `usage.output_tokens` from the response instead of treating `max_tokens` as the largest possible total. The field keeps its meaning otherwise: it covers thinking and text together, and Claude doesn't write past it.